In early August 2025, Ingrid, who leads a small design studio, wanted her staff to build shareable AI apps inside Claude. The studio was on a Team plan, and the plan list she remembered from the announcement hadn't included it.

The capability in question was Claude-powered artifacts, apps built in the Claude app that interact with Claude through an API. Anthropic's July 25, 2025 article said it was available in beta to Free, Pro, Max, and Ultra plan users. An update dated July 31, 2025 added: "Now available on Team and Enterprise plans."

Ingrid's studio was therefore covered. Her designers could start by enabling the interactive capability in the Claude app and describing what they wanted to create, with Claude writing the code.